# CursorBench: a benchmark built from underspecified prompts

CursorBench is the internal benchmark of Cursor, an AI coding agent for building professional software. Cursor supports every major frontier model alongside its own, and Anthropic's customer story of July 17, 2026 says this makes the company an unusually neutral judge of how each model performs. Every model that Cursor evaluates goes through CursorBench, whose tasks simulate real developer work.

The benchmark came out of a mismatch. The team of Nate Schmidt, Cursor's engineer for evals and model behavior, noticed over time that public benchmark scores no longer lined up with how real developers received the models. They built their own test to capture the messy, underspecified ways engineers actually write prompts.

Two tasks show the style. In one, the prompt is a pasted stack trace and the single word "fix," so the model must infer the intent, find the root cause and validate the change on its own. In the other, the prompt blames the wrong module, which reveals whether the model challenges the user's assumption or follows it into a dead end.

A correct answer is table stakes on CursorBench; the team scores whether the model understood what it was being asked. Schmidt contrasts this with many evals, which present a well-defined problem with constraints. With real users, he says, "The model has to infer that the user has a problem and what they're trying to convey, identify the root cause, fix it, validate the fix, and report back."

Claude Fable 5 scored 72.9% on CursorBench at Max effort, which set a new high as of the July 2026 story.